Chidi's team spun up a Keycloak server for a hackathon, and its admin password has since been shared around the office. He now wants to reuse it as the login for the company's Claude Code users, expecting a fake identity to be caught further down the line.

Claude apps gateway works with any OIDC-compliant identity provider that meets its requirements, Keycloak included, but it doesn't defend against a malicious one. The OpenID Connect (OIDC) provider signs the id_tokens that the gateway trusts, so it can assert any identity. This threat is out of scope for the gateway's threat model because the provider is your infrastructure to secure.

Whoever takes over that Keycloak server could therefore sign in as any developer. Chidi should secure the server first, or register the gateway with a provider that his company already controls tightly.